**Q: Can I stop the newsletter auto-archiver in the claude-agent-sdk-demos email-agent demo from notifying me each time? I figured the notification was required.**

It's optional, so delete it if you want silent archiving. Once the TypeScript `auto_archive_newsletters` listener has identified a newsletter, it makes three calls on the `ListenerContext` passed to its handler:

```typescript
await context.archiveEmail(email.messageId);
await context.markAsRead(email.messageId);

await context.notify(`📦 Auto-archived newsletter: "${email.subject}"`, {
  priority: "low"
});
```

The first call archives the message and the second marks it as read, both using the email's `messageId`. The third sends a notification with `priority: "low"` that quotes the subject. Removing `context.notify` keeps the archiving and mark-as-read steps and drops only the message to you.